**Q: I'm new to Terraform. How do I install Anthropic's provider, and which Terraform version do I need?**

Declare the Anthropic Terraform provider in the `required_providers` block of your configuration:

```terraform
terraform {
  required_providers {
    anthropic = {
      source = "anthropics/anthropic"
    }
  }
}
```

Running `terraform init` then installs it from the Terraform Registry. The minimum Terraform version is 1.0. If you want to set write-only secrets, you need Terraform 1.11 or later. Those are the arguments whose names end in `_wo`, such as vault credential secrets, and they are never stored in Terraform state.